Six jobs each get a command in one Claude marketplace plugin: reviewing the day (`/briefing`), re-explaining the last answer (`/bro`), logging one commitment (`/capture`), writing a day log with the first move for next session (`/close`), connecting a work tool (`/connect`), and processing a transcript or notes (`/debrief`). These are the commands shown in the listing for Unpaid Intern.